A business reporter is writing about why very old software still matters to ordinary people, and his editor asks whether anyone touches such code in daily life. He needs figures he can attribute.

Anthropic's article "COBOL Modernization with AI: Breaking the Cost Barrier" supplies two about COBOL, the legacy programming language. It says COBOL handles an estimated 95% of ATM transactions in the US, and that hundreds of billions of lines of COBOL run in production every day. It names finance, airlines and government as the areas whose critical systems depend on that code. The reporter should attribute both figures to Anthropic's article, keep the word "estimated" on the 95% figure, and limit that figure to the US.